A post-surgery follow-up bot drafts messages with the Claude API, sends them through an outside SMS gateway, and is about to adopt a Claude feature still marked beta. The product manager wants to tell hospital customers that the whole pipeline is covered.

The organization has HIPAA readiness, Anthropic's arrangement for protected health information (PHI) under a Business Associate Agreement (BAA), but that claim would overstate it in three ways:

- Data processed by external tools or services connected to the application, such as the SMS gateway, is not covered.
- Beta features are generally not covered under the BAA unless Anthropic's feature eligibility table explicitly lists them as eligible.
- Flagged content and legal holds also fall outside HIPAA readiness.

The developer should check the beta feature against the table and the signed BAA before sending PHI through it, and assess the gateway separately.